Before extending Claude Code from a pilot group to more engineering teams, a company may want numbers that back the decision. Exported sessions, commits, pull requests and estimated costs can serve as that evidence, and they can also populate an executive dashboard or a report for management. The export comes from the Claude Code Analytics API, the Admin API service that provides daily aggregated usage metrics for Claude Code users.